When listing what to clean up before self-hosted Claude Managed Agents goes from 0.20.0 back to an older release, one item can be left alone and another can't. The one to leave is scheduled deployments, which stop running until the next upgrade. The other is a kind of session whose turns can fail after the redeploy, so it must complete and then be archived while 0.20.0 is up. That kind is any session using async tools.